Four things that a person can do to a security control's attestation on the Security posture page are recording it, changing it, saving it again, and clearing it. A fifth event needs no person, since an attestation can end automatically. In the Activity Feed of Anthropic's Compliance API, those events carry the `action` values `attested`, `changed`, `renewed`, `cleared`, and `lapsed`, in that order. All five arrive under the same activity type, `org_security_control_attestation_updated`.